Only an email address arrives with each offboarding request at a coffee-subscription company, while removing someone from the Anthropic organization takes a user ID. The developer started writing a loop with a page counter to build an email-to-ID lookup.

No counter is needed. In the Python SDK, listing members through the Claude Platform Admin API returns an iterator that fetches further pages by itself, and `limit` sets the page size, never the total. Every user has `id`, `email` and `role`:

```python
ids_by_email = {}
for user in client.beta.organization.users.list(limit=10):
    ids_by_email[user.email] = user.id
```

This loop visits every member, ten per page. Other tools behave differently: curl against `GET /v1/organizations/users?limit=10` returns one page per request, and in `ant beta:organization:users list --limit 10` the flag caps the results.